A journalist on deadline needs background on an unfamiliar industry within the hour, and he cannot use any claim he is unable to trace. He doubts that a fast answer can also be checkable. Claude's Research feature, launched April 15, 2025, is built to deliver thorough answers complete with easy-to-check citations, so the reader can follow each finding back to where it came from. Anthropic says Research produces high-quality, comprehensive answers in minutes, which makes it practical for the several research tasks a person handles during a workday. According to Anthropic, this balance of speed and quality is what sets Research apart. The journalist can open the citations to confirm the points before quoting them.